An aggregate analysis of how an organization used Claude across a date range is called a Smart Report. Its scope can optionally be narrowed in three ways: by one or more directory groups, by the values of a directory attribute, or by product surfaces. Organization admins can start one, and so can delegates, who are members permitted to run reports on a limited scope. When either does, the activity list at `GET /v1/compliance/activities` records it as `claude_insights_report_triggered`.